A legally binding e-signature calls for a dedicated signing service rather than Anthropic's PDF Viewer plugin, according to the plugin's own disclaimer. The plugin's signing feature only puts a signature image onto the page of a PDF, and the result is neither certified nor cryptographic. This warning appears at the top of the instructions for `/pdf-viewer:sign`, the command in the anthropics/knowledge-work-plugins repository that places signature or initials images.